A support team that needs incoming tickets sorted by what the customer wants, how urgent the matter is and similar criteria can hand that sorting to Claude. The developer writes a prompt that classifies tickets and puts it into deployment. Evaluation comes afterward, followed by improvements to the routing. This use case on Claude Platform is called ticket routing.